Claude Duet accepts feedback and issue reports directly in the chat. Tell it in plain words what happened, and it passes your report to Anthropic's team. This applies to general feedback as well as to any issues you run into while using Claude Duet, the research preview of Claude that you message the way you'd message a person.